A used-textbook exchange prices listings in a Python worker and chats with students from a TypeScript server. One developer maintains both and keeps typing the region option in the wrong style.

Both Anthropic SDKs name their client for Amazon Bedrock's `bedrock-runtime` endpoint `AnthropicBedrock`. The import and the spelling of the option differ. Python imports from `anthropic` and uses `aws_region`:

```python
from anthropic import AnthropicBedrock

client = AnthropicBedrock(aws_region="us-west-2")
message = client.messages.create(
    model="us.anthropic.claude-opus-4-6-v1",
    max_tokens=256,
    messages=[{"role": "user", "content": "Hello, world"}],
)
```

TypeScript imports from `@anthropic-ai/bedrock-sdk` and uses `awsRegion`:

```typescript
import AnthropicBedrock from "@anthropic-ai/bedrock-sdk";

const client = new AnthropicBedrock({ awsRegion: "us-west-2" });
const message = await client.messages.create({
  model: "us.anthropic.claude-opus-4-6-v1",
  max_tokens: 256,
  messages: [{ role: "user", content: "Hello, world" }]
});
```

The shared ID sends Claude Opus 4.6 requests to the US regional endpoint. Models numbered 4.6 or lower don't support API version `2026-10-21` on Bedrock, so she installs `"anthropic[bedrock]<2"` with pip and `@anthropic-ai/bedrock-sdk@0` with npm.